Email bounces dropped at Montgomery County Food Bank once staff started matching records among three platforms, for donors, email and volunteers. The aim was for a past volunteer to appear in the right email and donor lists for targeted campaigns, something third-party import tools had never achieved. Because donor records contain personal information, the team does not put them into Claude. The food bank's Claude customer case study says Jay Martin and Stephanie Arend, its Data Analytics Manager, began the matching with Claude Fable.